An innovation director at an international firm wants to know whether any large law firm has gone past single prompts and is building systems that carry a legal task through several steps from start to finish.

Freshfields described such work on Anthropic's Claude for legal teams page. The firm said its approach in the Freshfields Lab has always been to build on the best available technology, and that "Claude's capabilities have become an essential part of our proprietary AI-powered solutions." It said it is going further by "co-developing agentic workflows with Anthropic that can handle multi-step legal tasks end-to-end." According to Freshfields, for its clients that translates into faster, more precise and more scalable legal services.